**Pulling an organization's plugin now and restoring it later**

When an organization-owned plugin in Claude Enterprise has to come off members' lists for a while, deleting it is the wrong move, since a delete is final. Use installation settings in the Plugins API. The organization-wide value goes to `not_available`. Groups with settings of their own would still follow those, so each one needs removing or switching to `not_available` too. Make one write at a time, and note that this has no effect on loading from a Claude Tag Bundle that already contains the plugin. The group settings are listed by `GET /v1/organizations/plugins/{plugin_id}/installation_settings`.